`anthropic-version` and `anthropic-beta` are the two headers listed for the Claude API's Update Compliance Settings endpoint (`POST /v1/organizations/compliance_settings`, in the beta part of the API reference). Both are optional. The `anthropic-version` header is a string, and `anthropic-beta` is an array of AnthropicBeta values. In a curl command for this endpoint, the version header can be passed like this:

```bash
-H 'anthropic-version: 2026-10-21'
```